**Q: If a Claude response stops because the output didn't fit the schema, can I still run whatever tool calls came back with it?**

Don't. The Claude API reports that case with the stop reason `schema_enforcement_failed`, meaning the model's output never matched the schema. A manual tool loop should handle it as a failure and execute nothing from that turn. With the Python SDK, test for it right after the `pause_turn` branch and before collecting `tool_use` blocks:

```python
response = stream.get_final_message()

if response.stop_reason == "schema_enforcement_failed":
    raise RuntimeError("output never matched the schema")
```

The early position matters. A loop that first breaks on "no `tool_use` blocks" could end as though the turn had succeeded, hiding the failure from the caller.